A deployment assistant asks the engineer, "Shall I push this to production?" while a staging check is still in progress. The app's home-made approval logic treats any next message on the user's side as a go-ahead. The staging check then finishes, and its output is the next thing sent.

With async tools on the Claude Messages API, a slow call is answered first with `status: "running"`, and its outcome follows as a late `tool_result`. After Claude ends its turn, the application delivers that late result in a `user` message. The message has the `user` role, but it carries tool output, and the engineer has said nothing. It must not be counted as the user's approval of a risky call. If Claude's next response calls the production deploy tool, the application still needs the engineer's actual approval before running it.